**Process steps for a short story prompt**

Process steps, which are specific steps that a prompt gives Claude to follow, can be added to a request for a short story about a character who discovers a hidden talent. One example set has four steps:

1. Brainstorm 3 talents that would create dramatic tension
2. Pick the most interesting talent
3. Outline a pivotal scene that reveals the talent
4. Brainstorm 3 supporting character types that could increase the impact of this discovery